**I mostly work from the shell. `claude attach` just exited with a message about a dead terminal host. What do I run next?**

Run the same command again. If a Claude Code background session is already marked failed because its terminal host process died, `claude attach <id>` restarts it. Otherwise the command prints the cause and exits, with a message that begins:

```text
Couldn't attach to <id> — This session's terminal host process died (the conversation is saved)
```

The second `claude attach <id>` reopens the session after printing:

```text
Session <id>'s terminal host died — restarting it on a fresh one…
```

The conversation is saved either way. This restart doesn't work for a row that runs a shell command, which you have to dispatch again.